**How do I actually clear a GitHub repository access error in a Claude Code project, and how do I get the failed task going again afterward?**

Start with the error message itself. When a thread or the project can't reach one of its repositories, the message may offer a button such as **Install on GitHub** or **Select repositories**, and clicking it is the way to fix GitHub access. If no button appears, go through the GitHub access setup for projects. With access repaired, return to the project conversation and ask Claude to start a new thread for the same work. These steps apply to Claude Code Projects, which are in public beta.